# Resource subscriptions in the MCP Inspector: two eras, one button

The MCP Inspector is a debugging tool for Model Context Protocol servers, and it gives each server a protocol era setting. The legacy era covers the protocol before the 2026-07-28 revision, and the modern era covers it as of that revision. A resource's **Subscribe** button exists in both eras, but the traffic behind it differs.

## Legacy era

A click on **Subscribe** sends `resources/subscribe`. The subscription acts as a session flag, so the Subscriptions section lists the resource's URI without any indicator of stream status. Each time the resource changes, the server emits `notifications/resources/updated`, and the Inspector records a last-updated time on the tile for that subscription.

## Modern era

Here the click sends `subscriptions/listen`. The request includes a filter that holds `resourceSubscriptions` together with any `*ListChanged` opt-ins that apply, for example `resourcesListChanged`. The server confirms the subscription by sending `notifications/subscriptions/acknowledged`.

A modern subscription is a long-lived stream, so the header of the Subscriptions section gains a badge that reports the stream's status:

| Badge | Meaning |
| - | - |
| `Connecting...` | The state shown first, before `Listening`. |
| `Listening` | The state that follows `Connecting...`. |
| `Reconnecting...` | The stream dropped, and the Inspector is sending `subscriptions/listen` again. |
| `Stream ended` | The stream has closed for good. |
| `Not acknowledged` | The server answered the listen with a plain result and never acknowledged it. No retry follows. |

## Seeing both locally

The Inspector repository ships composable test servers, each started from a JSON config. Use `test-servers/configs/subscriptions-legacy-http.json` for legacy behavior and `test-servers/configs/subscriptions-modern-http.json` for modern behavior. The legacy server also offers an `update_resource` tool, which lets you drive the notification round-trip yourself.